Developers who want to discover, prioritize, validate, and remediate security risks across the software development lifecycle, and to do so right from their coding agent, can find a plugin for that purpose on the Claude marketplace. The plugin is called AWS Continuum, and its page sits at claude.com/marketplace/plugins/aws-continuum.